On a developer support rotation, Tomás receives a one-line ticket: "Can't split my web meeting into small groups. Help?" He could guess at a fix, but the ticket leaves out who the sender is in the meeting and how the meeting is embedded.

The partner-built Zoom plugin in Anthropic's knowledge-work-plugins repository has a reference on breakout rooms in the Meeting SDK's web Component View, and its first step is to confirm context. It lists two questions:

1. Is the user the host or a participant?
2. Is the user on Client View (`ZoomMtg`) or Component View (`ZoomMtgEmbedded`)?

Both answers shape the reply. The reference describes breakout rooms as a host-controlled feature, so the role matters. It also says programmatic control often requires APIs supported by the view type in use, so the view matters. Tomás sends both questions back before proposing any code.